**I set `ENABLE_PROMPT_CACHING_1H_BEDROCK=1` ages ago for Claude Code on Amazon Bedrock. Is that still the right way to get the longer prompt cache?**

No. `ENABLE_PROMPT_CACHING_1H_BEDROCK` is deprecated in Claude Code, and its replacement is `ENABLE_PROMPT_CACHING_1H`. Setting the newer variable to `1` requests a 1-hour prompt cache TTL (time to live) in place of the default 5 minutes, and Amazon Bedrock users are among its intended audience. Writes to the 1-hour cache are billed at a higher rate.

```bash
export ENABLE_PROMPT_CACHING_1H=1
claude
```

The old Bedrock-specific name has one more limitation: it does nothing in Claude apps gateway sessions. That holds even if the gateway routes your requests to Amazon Bedrock.